`flatten_asm` is a Python function provided in the flattening guide of the instrument-data-to-allotrope skill (bio-research plugin, anthropics/knowledge-work-plugins). It accepts parsed ASM JSON, a hierarchical format for measurement data, as `asm_dict`, along with an ASM technique type that defaults to `"cell-counting"`. It returns a pandas DataFrame with one row per measurement. The implementation imports the `json` and `pandas` libraries:

```python
import json
import pandas as pd

def flatten_asm(asm_dict, technique="cell-counting"):
    """
    Flatten ASM JSON to pandas DataFrame.
    
    Args:
        asm_dict: Parsed ASM JSON
        technique: ASM technique type
        
    Returns:
        pandas DataFrame with one row per measurement
    """
```